**Troubleshooting: Chat and Cowork numbers fell after a Team organization moved to unified Claude**

**Symptom.** A Team organization turned on Chat and Cowork unified, the setting for the new unified Claude experience that brings chat and Cowork into a single conversation. Spend, tokens, or messages under Chat and under Cowork now look lower than they did before.

**Likely cause.** The usage was relabeled. For members with access to the unified experience, chat and Cowork activity is reported on a separate line named Chat and Cowork unified. The relabeling leaves counting and billing unchanged, so the apparent drop is not a change in how the work is charged.

**Fix.** Add the third line to any total. A sum of spend, tokens, or messages for chat and Cowork needs Chat, Cowork, and Chat and Cowork unified. A spreadsheet that sums only the first two will seem to decline as members move over.

**If the unified line has no history.** This is expected. Data for the unified experience begins on the day a member first gets access, and whatever that member did earlier remains under Chat or Cowork. A comparison with a period before the change has to read the old lines for the old dates.

**If recent work is missing from the analytics dashboard.** New activity can take up to two days to appear. When access began today or yesterday, wait out that window before treating a low or empty Chat and Cowork unified figure as a problem.